Kenji ships a helper script alongside his Claude Code skill. It runs when he starts from one folder and fails with a missing file from any other, because the skill points to the script with a relative path. His workaround, a hard-coded path from his own laptop, breaks for teammates.

`${CLAUDE_SKILL_DIR}` is the variable he needs. Claude Code expands it to the directory that contains the skill's `SKILL.md` file. It is meant for bash injection commands that reference scripts or files bundled with the skill, and it works regardless of the current working directory. A path to a bundled script looks like this:

```text
${CLAUDE_SKILL_DIR}/scripts/helper.py
```

If Kenji later moves the skill into a plugin, the variable points to the skill's own subdirectory within the plugin. It does not point to the plugin root, which has the separate variable `${CLAUDE_PLUGIN_ROOT}`.